**Q: I want to attach a Claude Tag bundle with some powerful credentials to our public #ops channel. Only six people are in it. Is that fine?**

The current member count doesn't limit anything. A Claude Tag bundle attached to a public Slack channel grants its access to anyone who joins that channel, and in most Slack workspaces anyone can join a public channel. A seventh person who joins #ops tomorrow gets the same access as the six who are there today. In practice, the channel's join policy becomes the access control for whatever the bundle grants.

Keep elevated credentials in private channels. For this bundle, use a private channel for the ops team and attach it there.